**Q: How can my RTMS app find out whose camera it could subscribe to in a Zoom meeting?**

A: Watch two events. The March 2026 notes in the RTMS manual WebSocket example of the partner-built Zoom plugin (anthropics/knowledge-work-plugins) described `PARTICIPANT_VIDEO_ON` (8) and `PARTICIPANT_VIDEO_OFF` (9) as new events that tell a client which participants currently have subscribable camera streams. The example handles them as event types inside `EVENT_UPDATE` messages on the signaling WebSocket and keeps a set of user IDs per stream:

```javascript
case 8:  // PARTICIPANT_VIDEO_ON
  for (const participant of participants) {
    const set = activeVideoUsers.get(streamId) || new Set();
    set.add(participant.user_id);
    activeVideoUsers.set(streamId, set);
  }
  break;
case 9:  // PARTICIPANT_VIDEO_OFF
  for (const participant of participants) {
    activeVideoUsers.get(streamId)?.delete(participant.user_id);
  }
  break;
```